Sentences such as "I'm very happy today!" and "That movie wasn't great" carry meaning, and software that needs to operate on that meaning mathematically first needs it expressed as numbers. Converting words and sentences into such a numerical form yields a text embedding. Developers building retrieval-augmented generation (RAG) pipelines around Claude use these numerical representations of meaning as the foundation for semantic search, which finds content by meaning rather than by exact words.